Two add-ons on a litigation associate's computer have similar names. He wants one removed but worries that a typo will wipe out the other before he can react.

He installed both through the Legal Builder Hub, the plugin in Anthropic's claude-for-legal repository that installs community legal skills. Its `uninstall` skill includes the rule "Confirm before removing files." Before deleting anything, Claude is told to show the user every path that will be deleted, and to proceed only on an explicit `yes`. The associate can read the list of paths, check that they belong to the skill he meant, and answer `yes` if they do. Without that explicit answer, the instruction does not allow the deletion to go ahead.